To post an alert to a Zoom Team Chat channel on a schedule and have it sent as a user, a cron job (a scheduled task) triggers, refreshes the user token, and then sends the message to the channel. The token refresh comes before the send. The team-chat skill in the Zoom plugin, a partner-built Claude plugin in Anthropic's knowledge-work-plugins repository, gives this sequence as its Team Chat API approach.